**The `/goal` command in Claude Code**

`/goal` is a built-in Claude Code command that acts as a shortcut for a session-scoped, prompt-based Stop hook. A Stop hook runs when the main agent has finished responding and can control whether Claude continues, and a prompt-based hook is one whose handler is an LLM prompt. The command is meant for cases where you want Claude to keep working toward a condition and would rather not write hook configuration yourself.